`usage` replaces `cost` in the rows that the Usage and Cost Analytics API's usage endpoint returns. The endpoint reports token usage and takes the same parameters as a cost request by project or project tag (beta, Claude Enterprise), including the dates and the group-by values `claude_project_id` and `tags.claude_project[cost_code]`. In the C# and Go SDKs the two fields are capitalized, so `Usage` takes the place of `Cost`.